**Does a new Claude Code skill need a restart, and who gets it?**

There is no need to restart Claude Code after it creates a skill, because the new command works immediately. Teammates get the skill too: anyone who clones the repository has it. Take a skill, meaning a saved multi-step prompt, that runs tests and drafts a commit message under the command `/ship`. It can be run right after Claude Code writes it, and it lives in the `SKILL.md` file under `.claude/skills/ship/`.